Tobias is writing the policy program that approves outbound calls for his team's agent, and he wants to attach long explanations to denials and rewrite many headers on approvals. He wonders how much he may send. His program is a decider for srt-proxy, the standalone proxy in Anthropic's Sandbox Runtime, and decider protocol version 1 caps its verdicts. An allow's `setHeaders` has the same limits as a request, including 190 header values and 64 KiB of names and values. Its `removeHeaders` holds at most 190 names and 64 KiB, and a reason is at most 1 KiB. Sizes are UTF-8 bytes. A short denial fits easily:

```json
{"t":"verdict","id":7,"action":"deny","status":451,"reason":"not here"}
```

A verdict past any limit breaks the protocol, which kills the link: pending and later requests get 503, and the proxy shuts down.